A stargazing planner gives Claude its own telescope-schedule tool alongside server tools, and the developer lumps every unfinished reply into one "tool stuff" branch. Some of those replies have nothing for the app to run, and the branch stalls.

The Claude Messages API separates the cases through `stop_reason`, the response field that says why generation stopped. With `tool_use`, Claude is calling a tool: the app runs it and returns the result. If the response includes a server tool call that has no result block yet, that call completes in a later response. With `pause_turn`, a server-tool loop reached its iteration limit, and the app sends the assistant content back so the turn continues.

The planner therefore needs two branches. For requests that enable Resumable Messages, a beta in which one turn spans several requests, both values follow the Resumable Messages steps instead.